Claude Tag, which is @Claude working in Slack channels, bills its channel work to the organization and not to the person who asked. The charges draw on an organization usage balance, and that balance has a spend limit. An individual user's seat is not billed for what Claude does in a channel. Anthropic's On-Call Kit states this in its TAG-SETUP.md guide.